Channel memory and routines in Claude Tag are changed by talking to Claude in the Slack channel itself, so neither has a settings page for making those changes. Owners can review both from the **Activity** page, using its **Scheduled work** and **Memory** tabs. Editing or deleting memory entries is limited to an Owner.